A card used for a Claude Team plan may carry one name while the organization wants another name to appear on its invoices. To get that result, an organization Owner goes to Organization settings > Billing and adds or updates the payment method. During that step, the Owner should check the box labeled "Use a different name on invoices".